Skills-directory plugins can stop loading in Claude Code because of either of two administrator settings. Locking any customization type through `strictPluginOnlyCustomization` stops them, and no allowlist entry changes that outcome. Setting the marketplace allowlist `strictKnownMarketplaces` also stops them, unless the list includes an entry whose `source` is `skills-dir`:

```json
{
  "strictKnownMarketplaces": [
    { "source": "skills-dir" }
  ]
}
```